**List RBAC Roles (Claude API)**

List RBAC Roles is one of the organization endpoints in the Claude API. It lists the RBAC Roles in the organization. The operation uses the HTTP `GET` method on the following path:

```
GET /v1/organizations/rbac_roles
```

The path ends at `rbac_roles` and contains no role ID, unlike the Get RBAC Role path, which adds `{rbac_role_id}` to name one role.